**I noticed IAM policy names like `AnthropicInferenceAccess` and `AnthropicReadOnlyAccess` while setting up Claude Platform on AWS. Since they start with "Anthropic," I figured I'd need to ask my Anthropic rep to send me the JSON. Is that how it works?**

No, AWS supplies them. They are AWS managed IAM policies built for common access patterns on Claude Platform on AWS, and the same set includes `AnthropicFullAccess`, `AnthropicLimitedAccess`, and `AnthropicSelfHostedEnvironmentAccess`.

This matches how the two companies divide the work. Anthropic operates the platform and runs the Claude models, while AWS contributes authentication (SigV4 request signing or an API key), IAM-based access control, and billing integration. When your access pattern isn't one of the common ones, write a custom policy against the `aws-external-anthropic` action namespace.